**Update principles in the claude-md-improver templates reference**

The claude-md-improver skill, part of Anthropic's claude-md-management plugin, sets four principles in its templates reference that apply when updating any CLAUDE.md file. Be specific means using the project's actual file paths and real commands. Be current means verifying information against the actual codebase. Be brief means one line per concept when possible. Be useful is posed as a question: "Would this help a new Claude session understand the project?"